**Can I just sign up somewhere to get self-hosted Claude Managed Agents, or is it gated? A teammate says our company already has it, but I can't see anything.**

Access to self-hosted Claude Managed Agents is by request, and the request goes through your Anthropic account team. Contact them if your company doesn't have access yet.

Your teammate's comment suggests the second route applies to you. When you're a member of a Claude Console organization that has already been granted access, sign in to the Claude Console at https://platform.claude.com and switch to that organization. If you belong to several organizations, make sure the one you switch to is the one that has access.